**Translating a cURL call into Python: where does the endpoint type go?**

In a cURL call to Claude Models on Google Cloud (Google managed), the URL's host and its `locations` segment express the endpoint type. When that call is rewritten with an SDK, the choice moves out of the URL and into the region value supplied while creating the client. A call that used the host `aiplatform.us.rep.googleapis.com`, the US multi-region endpoint, becomes this Python client built with `AnthropicVertex`:

```python
from anthropic import AnthropicVertex

project_id = "MY_PROJECT_ID"
region = "us"

client = AnthropicVertex(project_id=project_id, region=region)
```